**`content_mode`: `metadata_only` or `content`**

`content_mode`, nested under `traces` in the Anthropic SDK's OpenTelemetry options, decides whether spans carry prompts and responses. Its default is `metadata_only`, and the value `content` adds them. The name varies by SDK: `traces.contentMode` in TypeScript, Java and PHP, `Traces.ContentMode` in C#, `option.WithOpenTelemetryTracesContentMode()` in Go and `Traces::content_mode()` in Rust. The environment form is `ANTHROPIC_OPEN_TELEMETRY_TRACES_CONTENT_MODE=content`. In Python:

```python
from anthropic import Anthropic

client = Anthropic(open_telemetry={"traces": {"content_mode": "content"}})
```